An analyst at a language school charts how much staff say compared with Claude, and how often tools run, across exported conversations. The Claude Duet numbers look broken: voice calls seem one-sided and tool counts are low. The exporter is not necessarily at fault.

Claude Duet sessions come from the Compliance API's remote session endpoints, in beta, for Claude Enterprise organizations, with `product_surface` `claude_duet`. Their transcripts leave out some content, including:

- Claude's side of voice calls
- Memory, internal tools, and many other tools' inputs and results
- Helpline and election information banners
- Claude's earlier turns in a session that was moved from another product

The list is not exhaustive. Turn ratios and tool counts built on these transcripts will understate what happened, so the developer should chart `claude_duet` sessions separately and label them as partial records.